Yusuf, a solo developer, has three things to connect to his Claude Code plugin: a program on his own machine, a hosted service with a sign-in flow, and a REST endpoint. He needs to know which kind of connection suits each.

The mcp-integration skill in Anthropic's plugin-dev toolkit covers four Model Context Protocol (MCP) server types: stdio (local), SSE (hosted/OAuth), HTTP (REST) and WebSocket (real-time). Yusuf's local program matches stdio, the hosted service matches SSE, and the REST endpoint matches HTTP.

Those same three types have example configurations in the skill: stdio, SSE and HTTP. Three reference docs go deeper: server-types (~3,200 words), authentication (~2,800 words) and tool-usage (~2,600 words). Phrases such as "add MCP server", "integrate MCP" and "configure .mcp.json" are among the skill's triggers.